# How to check why a telemetry destination is not receiving traces

The `anthropic_beta_telemetry_destinations` data source in the Anthropic Terraform provider (public beta) lists telemetry destinations, the OTLP/HTTP endpoints to which the API delivers traces. Three read-only parts of each item help explain a silent destination. This configuration reads them:

```hcl
data "anthropic_beta_telemetry_destinations" "all" {}

output "destination_status" {
  value = [
    for d in data.anthropic_beta_telemetry_destinations.all.items : {
      id             = d.id
      state          = d.state
      traces_enabled = d.traces.enabled
      workspaces     = d.workspaces
    }
  ]
}
```

1. **Look at `state`.** It says whether the destination receives deliveries. For a disabled destination, `state.disabled.reason` records whether a caller or the API disabled it and, if the API did, why. The reason has four nested attributes: `caller`, `invalid_address`, `redirect` and `sustained_failure`. Terraform does not change `state`, so after the API disables a destination, enable it again through the Console or the API.

2. **Look at `traces.enabled`.** This Boolean is a separate attribute from `state` and tells you whether the destination receives traces. If it is false, the destination still keeps its other settings.

3. **Look at `workspaces`.** It describes which of the organization's workspaces the destination covers, through the nested attributes `all`, `exclude` and `include`. A workspace is covered when the destination's type is `all`, when the `include` list has the workspace, or when the `exclude` list does not have it.

Replacing the destination with `terraform apply -replace` also gives an enabled destination. It deletes the old one first, however, so export stops if the API refuses the new one.